The admin screen of a game studio's dialogue-writing tool has a dropdown where writers pick which Claude model drafts their lines. The options come from a list that a developer typed into a config file months ago, and she has to remember to edit it by hand.

She can ask the Claude API for the list instead. The Models API lists the available Claude models along with their details, so the dropdown can be filled from the response. The call is `GET /v1/models`:

```
GET https://api.anthropic.com/v1/models
Authorization: Bearer <token>
anthropic-version: 2026-10-21
content-type: application/json
```

Here `<token>` stands for an access token or a Developer API key, and `2026-10-21` is an example of an API version. The hand-kept config entry is no longer needed.